A gap between the Claude Code Review costs shown at claude.ai/analytics/code-review and the amount an organization is invoiced can occur, since analytics figures aren't guaranteed to match billing. The dashboard serves for monitoring spend, and its per-repository costs are estimates at list price. When the exact amount matters, such as when reconciling a month's Code Review charges, use the Anthropic bill.